**Pressing Enter at the trust prompt stops Remote Control**

Hitting Enter without typing anything has the same effect as typing `n` when Claude Code asks whether you trust the directory during Remote Control startup. The result is exit code 1 and a message, `Remote Control did not start`, that names the directory. The prompt in question is `Trust <directory>?`, shown by `claude remote-control` from v2.1.284. If you meant to trust the directory, start `claude rc` (the alias) once more and type `y`.